Support tickets for a small team's meeting recorder keep saying only that "a call failed." The developer on duty wants a readable log message for each failure that the library can report.

Many methods in the Zoom Meeting SDK for Windows return an `SDKError`. The Windows reference in the Zoom plugin, from Anthropic's knowledge-work-plugins repository, lists twelve codes. `SDKERR_SUCCESS` means success. `SDKERR_UNINITIALIZE` means the SDK is not initialized, `SDKERR_UNAUTHENTICATION` means not authenticated, and `SDKERR_NO_PERMISSION` means no permission. Missing devices appear as `SDKERR_NO_AUDIODEVICE_ISFOUND` and `SDKERR_NO_VIDEODEVICE_ISFOUND`. Three codes concern how the API was called: `SDKERR_INVALID_PARAMETER`, `SDKERR_WRONG_USAGE` and `SDKERR_TOO_FREQUENT_CALL` (API called too frequently). The remaining ones are `SDKERR_INTERNAL_ERROR`, `SDKERR_SERVICE_FAILED` and `SDKERR_MEMORY_FAILED`, the last for a failed memory allocation.

She maps each of the twelve to a sentence in the log, copying the spellings exactly.